An angel investor is advising a founder whose product has just found its first users. Out of habit he starts to recommend raising more money and hiring specialists before the next step, then wonders whether that sequence is still required.

The habit he is following is what Anthropic's "The Founder's Playbook: Building an AI-Native Startup" calls the traditional startup growth arc. The playbook writes that path from idea to scale as validate → raise → hire → build → raise again → grow → hire more → repeat. It then argues, in describing the startup lifecycle for 2026, that AI has erased the expectation that each new phase requires three things: a bigger team, a different skill set and a fresh funding round. On Anthropic's argument, the investor need not assume that the founder's next phase has to begin with new hires or new capital.